Where should a recycling hauler begin? Its lone developer has approval to teach Claude company procedures, and a blank page.

Agent Skills, directories containing a `SKILL.md` file and any bundled files, are how such procedures get packaged. The enterprise lifecycle for them opens with a planning step that happens before any writing. It looks for workflows with one of three traits: they are repetitive, they are error-prone, or they require specialized knowledge. Those workflows are then mapped to organizational roles, and the team determines which are candidates for Skills.

At the hauler, the daily tonnage summary is repetitive and belongs to dispatchers. Contamination surcharges are error-prone and belong to billing clerks. Grading baled plastics takes specialized knowledge and belongs to yard leads. The developer picks candidates from that list and moves them to the next step, create and review.